**Q: Can a hook tell Claude Code's auto mode something about a tool result, like that a query only hit staging?**

Yes, in Claude Code v2.1.236 or later. A `PostToolUse` hook can return `classifierContext`, a short note about that call's result. It goes to the auto mode classifier rather than to Claude, for the classifier's review of later actions:

```json
{
  "hookSpecificOutput": {
    "hookEventName": "PostToolUse",
    "classifierContext": "This query ran against the staging database, not production."
  }
}
```

The classifier reads the note as information from the application hosting the session, so never copy untrusted tool output or third-party text into it. Keep it to a brief assertion about that one call, such as a fact about its origin or a user statement about it. Don't use it for unrelated messages or a stream of events.